To record where suspect parts are and what should happen to them, a nonconformance report (NCR) in the claude-for-manufacturing plugin gives each place a quantity (`qty`), a unit (`uom`), a verification flag (`checked`), an `action`, a `source_ref` and an `urgency` of `immediate`, `same_day` or `routine`, alongside the `location` itself. Customer locations also name the `customer`, each customer getting its own entry. Nobody is assigned yet, so the required `owner` field stays null. These fields make up one entry of the `containment` list:

```yaml
containment:
  - { location: in_transit, qty: 60, uom: each, checked: true, action: "Intercept shipment SH-30244 at carrier.", urgency: immediate, owner: null, customer: "Example Aerospace", source_ref: "netsuite:shipment/SH-30244" }
```